Wanting the capabilities of Claude Mythos 5.2 (`claude-mythos-5-2`) does not by itself require going through verification. That model is limited to organizations verified through Anthropic's verification programs, of which the Cyber Verification Program is an example, but a second model matches its capabilities and is offered to every customer. The second model is Claude Fable 5.2 (`claude-fable-5-2`).